Anthropic's article "Fix software bugs faster with Claude" (October 28, 2025) notes, in its guidance on Claude Code, that some bugs require structured reasoning rather than direct debugging. It suggests prompts such as "Think through concurrency issues if two users trigger checkout simultaneously" and "What breaks if we shorten token expiry from 24 hours to 15 minutes?" The article says Claude breaks such problems down systematically, identifies race conditions and suggests mitigation strategies.